An on-call assistant for a network operations team accumulates pasted logs throughout an incident. Its developer wants older discussion condensed automatically and is looking for the exact switches to flip.

Compaction on the Claude API fits: once input tokens reach the trigger (default 150K), it summarizes earlier context server-side. The feature is beta and runs on Fable / Mythos 5/5.1/5.2, Opus 4.6+, and Sonnet 4.6+. Enabling it in the TypeScript SDK takes the beta namespace, a beta flag and a context-management edit:

```typescript
const response = await client.beta.messages.create({
  betas: ["compact-2026-01-12"],
  model: "claude-opus-5-6",
  max_tokens: 16000,
  messages,
  context_management: {
    edits: [{ type: "compact_20260112" }],
  },
});
```

The two identifiers are spelled differently. The flag in `betas` is hyphenated, `compact-2026-01-12`, while the edit type is `compact_20260112`, with an underscore and an unbroken date. The `messages` array is typed `Anthropic.Beta.BetaMessageParam[]`.